A freelance consultant, Jonas, reviews a client's Claude Code plugin and has one afternoon to improve the packaged guidance inside it. He needs to know where his attention matters most. The skill-development skill in the plugin-dev plugin (anthropics/claude-plugins-official) closes its workflow by naming three things to focus on for effective skills that load when needed and provide targeted guidance.

Strong trigger descriptions are third-person descriptions with specific phrases users would say, such as "create a hook". Progressive disclosure keeps core concepts in SKILL.md and moves detail to references/, where it is loaded only when needed. An imperative writing style gives direct instructions: "Validate the input before processing." in place of "You need to validate the input." Jonas therefore sharpens each vague description, moves long passages out of oversized SKILL.md files, and rewrites second-person sentences as commands.